**Decision guide: is the MegaScenes Video Generator plugin a fit?**

Four questions help in deciding whether to add Video Generator, a plugin made by MegaScenes and listed in the Claude marketplace.

*Is the goal animated text in a finished video file?* The plugin's motion-title-cards component is intended for a person who wants animated text cards delivered as an MP4. It directs Claude to take the titles and supporting sentences that the person provides, render them with MegaScenes, and hand back a link to the file. A request of that shape is the case the component was written for.

*Is footage from a generative model expected?* If so, MegaScenes' description points elsewhere. The developer states that the cards are rendered locally and that no generative media model is used to render them.

*What comes with the plugin?* It has two parts. Alongside motion-title-cards, there is a component called "Video Generator Megascenesapp", which connects to megascenes.com. Anyone adding the plugin should expect that connection to the developer's site as part of the package.

*Who is behind it, and has anyone confirmed that?* MegaScenes is the maker, and the plugin carries the Verified developer tier. In the Claude marketplace, Verified marks a plugin whose developer has had its identity verified by Anthropic, so the label speaks to who MegaScenes is.